The instagram-brand-voice-localization skill is part of Instagram Posts Skills - Automations.app, a plugin in the Claude marketplace on claude.com. Its listing says the skill adapts the text and graphics of static Instagram posts to five things: a documented brand voice, the language of the audience, regional context, reading direction and cultural nuances.